**Q: We're on Claude Enterprise and I'd like to block certain Microsoft Purview labels so Claude skips that content. Can every Enterprise customer do this? And where would I read the details?**

Not every one can. Although sensitivity label blocking is generally available on the Claude Enterprise plan, Anthropic says it isn't available to some organizations, including those that have enabled HIPAA. HIPAA-enabled organizations are the example Anthropic names in the Claude changelog. For the details, the Help Center article on the feature covers three things: setup, what isn't checked, and who can't use it. The part on what isn't checked matters because blocking of Microsoft Purview labels is best-effort and doesn't cover all files or surfaces.